# How to confirm a rollback of self-hosted Claude Managed Agents

A rollback returns a self-hosted Claude Managed Agents deployment to the release that it ran before an upgrade. Once the old release is deployed, test it before your clients send work again.

1. Restart any port-forward and any workers that you stopped for the rollback.
2. Start a session and ask the agent to run a command.
3. If the command runs, start your clients again.
4. If the check fails, or an earlier rollback step failed, troubleshoot the deployment.

A passing check doesn't mean that every setting can return to normal. Idle cleanup, the feature that deletes a session's `/workspace` files after the session has been idle for a set time, is turned off for every rollback. With it off, idle sessions hold on to their files, so monitor disk space from this point on.

Two conditions decide how long cleanup stays off, and either one is enough to keep it disabled:

- **The deployment runs 0.17.x or earlier.** Keep cleanup off until you upgrade again.
- **You recently restored a database backup.** Keep cleanup off until your usual idle limit has passed since the restore. With a limit of 7 days, you wait 7 days from the restore.

When both conditions apply, both must clear. A deployment on 0.17.x that was restored a month ago has passed a 7-day wait, but cleanup remains off until the next upgrade.